**Trading speed against thoroughness per turn**

More thorough analysis may come at the price of a longer wait, and the beta Messages API offers a per-turn control over that trade-off. You choose one of `low`, `medium`, `high`, `xhigh` or `max` and assign it to the optional `effort` field, inside the `output_config` object of a message with `role: "system"` in the `messages` array sent to `POST /v1/messages`.

```json
{"role": "system", "content": "Give a quick summary.", "output_config": {"effort": "low"}}
```